Building a gallery of participant videos requires each participant's user ID. The Windows Custom UI example in the partner-built Zoom plugin (Anthropic's knowledge-work-plugins repository) walks an `IList<unsigned int>*` using `GetCount()` and `GetItem(i)`, and makes no more gallery elements than its `MAX_GALLERY` cap allows. That list comes from two Zoom Meeting SDK calls, `GetMeetingParticipantsController()` on the meeting service and then `GetParticipantsList()`:

```cpp
IMeetingParticipantsController* pParticipants =
    pMeetingService->GetMeetingParticipantsController();
IList<unsigned int>* pUserList = pParticipants->GetParticipantsList();
```